Two owners compare notes at a conference. One runs a design studio on a Claude Team plan and never switched anything on, yet her staff have been giving Claude tasks through the **Cowork** option since day one. The other administers an Enterprise organization that has enabled HIPAA, and his members could not use Cowork until he went looking for the setting.

Both experiences match the defaults. On Team and Enterprise plans where members see **Chat** and **Cowork** as separate options, Cowork starts out on. The exception is an organization that has enabled HIPAA, where Cowork starts out off. In either case an Owner or Primary Owner can change it under **Organization settings > Cowork**, using the **Enable for your organization** switch.